Writers using Tomás's fiction co-writing tool complain about one thing: deep into a draft, the chat freezes while the app condenses the conversation, and they sit watching a spinner.

That freeze is traditional compaction, in which Claude summarizes the history only at the moment space is needed and the user waits for the result. In the Claude Cookbook recipe "Session memory compaction", which uses Python and `claude-sonnet-4-6`, traditional compaction of a short-story conversation took over 40 seconds.

The same recipe shows the alternative that Tomás needs, called instant compaction. A summary of the conversation, known as the session memory, is built in the background beforehand. When the writer triggers a compaction or the conversation reaches the hard limit, the summary already exists, so the app swaps it in and the writer continues without waiting.